A craft brewery's planning bot reads tank sensors and supplier prices through two external tool servers. The developer labeled one `supplier_prices` and the other `localhost:8080`, after its address. Ahead of a move from Claude Sonnet 5 to Claude Opus 5.6, he wants to know whether those labels are safe.

The bot uses the MCP connector, where each request names its MCP servers in `mcp_servers`. Claude Opus 5.6 rejects some server names. Short names made of ASCII letters, digits, hyphens and underscores, such as `example-mcp`, need no change, so `supplier_prices` can stay. The name `localhost:8080` is rejected because it contains a colon, and something like `tank-sensors` can replace it.

For a name that fits neither case clearly, a test request to Claude Opus 5.6 settles the matter. If the request fails, its 400 error gives the naming rules.